**Getting missing MCP tools back**

An agent on a self-hosted Claude Managed Agents server may find itself without MCP tools that it should have. Waiting in the same session won't necessarily fix this, and creating a new session might be what restores them. The underlying behavior is that the server leaves some failed MCP connections without a retry.